**Q: Doing a cleanup pass for our move to the 5.2 models. Where does `speed: "fast"` have to come out?**

Two rules cover it, for both Claude Fable 5.2 and Claude Mythos 5.2. Remove the setting in Claude Managed Agents: if an agent's `model` object sets `speed: "fast"`, delete it when you change the agent's model. Also remove it wherever the "Availability of fast mode" list doesn't show the model you're moving to.

Messages API requests on the Claude API can keep it, since both models support fast mode there. Claude in Microsoft Foundry is a separate case for Claude Fable 5.2: on deployments hosted on Anthropic, you leave out `speed` and target a `claude-fable-5-2-fast` deployment.